**Is there an Airwallex plugin for Claude, and how is it described?**

Yes. Airwallex is listed as a plugin in the Claude marketplace on claude.com, where it appears under the tagline "Manage global finances". The listing says that the plugin brings Airwallex's global financial capabilities to Claude, and it has an "Add to Claude" button. Below the description, the Airwallex listing names the tools that the plugin provides, among them `get_account_balances`, `create_billing_invoice` and `create_payment_link`.